A beekeeping cooperative logs hive inspections in an app whose backend is written entirely in Go. The members want Claude to turn rough field notes into tidy reports, and the lone maintainer wonders whether that means running a second service in another language.

It doesn't. The Anthropic Go SDK gives Go applications direct access to the Claude API, provided the project builds with Go 1.25 or newer. The library is designed around two patterns that Go developers already use. The first is context-based cancellation: a call such as `client.Messages.New` takes a context as its first argument. The second is functional options, small values that configure the client when it is created:

```go
client := anthropic.NewClient(
	option.WithAPIKey("my-anthropic-api-key"),
)
```

The maintainer confirms that the toolchain is at least Go 1.25 and writes the report feature inside the existing codebase.